Calendar events and reminders on a Mac can be managed through the same Claude marketplace plugin that works with NotePlan notes and tasks. The route is native macOS integration, as the plugin's listing puts it. The plugin in question is Noteplan, which is described as an MCP server for interacting with the NotePlan app on macOS.